Wen leads a documentation team whose agent writes release summaries that are then graded automatically. For each grading round she wants one log line: the verdict, the reason, and how many tokens the grading took.

One event in the Managed Agents beta of the Claude API holds all of it. `span.outcome_evaluation_end` is emitted when an outcome evaluation cycle, a round of grading the agent's deliverable, completes:

```
GET /v1/sessions/{session_id}/events?types[]=span.outcome_evaluation_end
```

`result` is the verdict. `explanation` is human-readable and, for a `needs_revision` verdict, describes which criteria failed and why. `usage` is the token usage summed across all grader model requests within that cycle, so Wen has nothing to add up per round. The event also has `outcome_id`, an `iteration` matching the corresponding `span.outcome_evaluation_start` event, and `outcome_evaluation_start_id`, the id of that start event, which lets her pair the two.